**Bedrock supports the compaction that keeps thinking valid, so I can use it with Claude Fable 5.2 there, correct?**

No, treat it as unavailable for that combination. Claude in Amazon Bedrock (`bedrock-mantle`) does have the form of on-demand compaction (beta `compact-2026-09-04`) where thinking in the kept turns stays valid, but model support varies from platform to platform. Claude Fable 5.2, Claude Mythos 5.2 and Claude Mythos 5.1 are examples of models not listed for it on Amazon Bedrock. The working rule is that a model the docs don't list on your platform doesn't have the form there. The Availability section at `https://platform.claude.com/docs/en/build-with-claude/compaction-thinking-blocks` names the models and platforms.